The exit code of a Claude Code self-hosted runner doesn't identify errors that repeat on every start. The runner uses the same code for a configuration error, such as an unsupported combination of flags, and for a failure that can clear by itself, such as the API staying unreachable through the runner's own retries. Base the decision to wait longer before a restart on how soon the runner exited, and read its output to learn why. Self-hosted environments are in public beta on Team and Enterprise plans.